# Troubleshooting: unexplained drops in a context-size chart

**Applies to:** agents on the Claude API that use the Python SDK and plot input tokens per turn, as the Claude Cookbook context engineering notebook does.

**Symptom.** The line falls on some turns, and it is unclear whether context management caused the fall.

**First check: the metric.** `usage.input_tokens` leaves out cached tokens, so a chart of that field alone dips on cache hits. The full context size is the sum of three fields, with an absent value counted as 0:

```python
u = response.usage
total_in = (
    u.input_tokens
    + (getattr(u, "cache_read_input_tokens", None) or 0)
    + (getattr(u, "cache_creation_input_tokens", None) or 0)
)
```

**Second check: clearing.** Tool-result clearing swaps tool results older than the most recent `keep` tool uses for placeholders. The response reports it under `context_management.applied_edits`. An edit there can include `cleared_tool_uses`, the number of results removed, and `cleared_input_tokens`, the tokens freed. The notebook reads both with a `None` default:

```python
cm = getattr(response, "context_management", None)
if cm is not None and getattr(cm, "applied_edits", None):
    for edit in cm.applied_edits:
        cleared_uses = getattr(edit, "cleared_tool_uses", None)
        cleared_toks = getattr(edit, "cleared_input_tokens", None)
```

**Third check: compaction.** Compaction condenses the conversation into a summary, and its signal appears in the response content. Look through `response.content` for a block whose `type` is `compaction`. Its `content` holds the summary that takes the place of earlier turns. The notebook logs an event for it and adds `{"type": "compaction", "content": block.content}` to the assistant message so the summary stays in the history.

Recording the turn number with each event, as the notebook does, lets you match the events against the chart.